**Q: First time working with Claude Tag Bundles here. What does a Bundle give Claude right after I create it, and is there a cap on how many we can have?**

A newly created Bundle grants nothing and is not attached to anything. You create one with Create Bundle in Anthropic's beta API:

```
POST /v1/organizations/claude_tag/bundles
```

The things a Bundle can grant include Plugins and GitHub repository access, which have their own endpoints, Update Bundle Plugins and Update Bundle Repositories. As for the cap, the Create Bundle request returns 400 if the organization already has 400 or more Bundles. The status code and the Bundle count happen to be the same number.